**The Claude Console just gave me a `clid_...` value for my app integration. Does that go on a server somewhere, or is there a library I'm missing?**

It goes in your iOS or macOS app, and there is no proxy for you to operate. The app-side configuration for App Attest, the method that authenticates genuine installations of your app to the Claude API, is written in Swift using Claude for Foundation Models. That package is Claude Platform's library for Apple Foundation Models. Pass your client ID to `.appAttest(clientID:)`, and the package attests the device, obtains an access token, and requests new tokens as they expire.

Your Xcode app target also needs the **App Attest** capability. The package is in beta: it requires the OS 27 betas, and APIs might change. Test on a physical device with a Secure Enclave.